Reading prompts and replies in a trace of Claude Messages API traffic requires spans with Full content; other spans omit them. On such an `anthropic.messages.create` span, the `system` prompt is a JSON string in the OpenTelemetry `SystemInstructions` schema, under `gen_ai.system_instructions`. The conversation sent in `messages` follows the `InputMessages` schema, under `gen_ai.input.messages`. The reply's `content` becomes a single `assistant` message in the `OutputMessages` schema, under `gen_ai.output.messages`. Stop sequences also count as content and are kept as a string array in `gen_ai.request.stop_sequences`. This holds for both Anthropic SDK spans and Claude API spans.